**How enabling agent teams changes delegation in Claude Code**

Agent teams, the experimental Claude Code feature enabled with `CLAUDE_CODE_EXPERIMENTAL_AGENT_TEAMS=1`, affect ordinary delegation as well as explicit team requests. Claude may give a subagent a name on its own. While agent teams are enabled in an interactive session, a subagent that Claude names launches as a teammate, an independent instance in a team, instead. A team can therefore form even though you never asked for one.